**Troubleshooting: an MCP App in Claude loads on desktop and web, but its requests fail on iOS**

*Symptom.* Your MCP App (the interface your MCP connector renders inside a Claude conversation) works on desktop and on the web. In the Claude iOS app, scripts, images, or API data fail to load.

*First check.* Look at everything that sits in front of those resources: your server, your CDN, and your web application firewall (WAF). Find out whether any of them grants access based on the `Referer` header.

*Cause.* As part of its tracking prevention, WebKit on iOS leaves `Referer` off cross-origin subresource requests. This happens in Safari and in the Claude iOS app, and it is tracked in WebKit bugs 206521 and 179053. A rule that demands a `Referer` sees none and rejects the iOS request, while the identical app passes on other platforms.

*Fix.* Switch the allowlist from `Referer` to `Origin`, a header that WebKit does send. Requests from your app arrive with an `Origin` under `claudemcpcontent.com`, so:

1. Allow requests whose `Origin` matches `*.claudemcpcontent.com`.
2. Return a corresponding `Access-Control-Allow-Origin` header.
3. Leave `Access-Control-Allow-Credentials` out of the response.

*Limits of the fix.* The wildcard is not unique to you. MCP Apps belonging to other connectors match it too, and they can then read the responses. Apply the pattern in two cases only: to public files, and to an API that both requires a token your app adds to each request and returns `Cache-Control: no-store`.